The `pre-meeting` skill in the Claude for Financial Advisors plugin normally asks the advisor which of two overlapping systems is the book of record, but it fixes two routes in advance and does not ask about them. First, the CRM's household record is the book of record, and the meeting-intelligence tool (Zocks) only colors it. Second, the held-away alts check reads an alts platform only when the prep document doesn't already read that platform's holdings.